**Why the team's plugin check is skipped at commit time**

A platform lead named Tomasz distributes a `simplify` skill, a packaged set of cleanup instructions, to his team through a plugin. He expected Claude Code to tell Claude to run it before commits, but Claude never gets that instruction.

The cause is the location. In Claude Code v2.1.286 or later, the instruction to run a `verify` or `simplify` skill before each commit (docs and test changes excepted) applies only when the skill loads from the enterprise, personal or project location at session start. Plugin skills, bundled skills and skills from a claude.ai account don't count. A `.claude/commands/` file with the same name counts when it loads from one of those three locations.

Tomasz can commit the skill as `.claude/skills/simplify/SKILL.md` in the repository, or deploy it in the managed settings directory. Claude must also be able to invoke it, and `includeGitInstructions` must not be turned off.